**Full list of project tag endpoints in the Claude Admin API?**

There are six, all in beta (beta header `ce-project-tags-2026-10-09`) and all under `https://api.anthropic.com/v1/organizations/apps`:

```
GET  /project_tag_keys                              List Project Tag Keys
GET  /project_tag_keys/{project_tag_key_id}         Get Project Tag Key
GET  /project_tag_keys/{project_tag_key_id}/values  List Project Tag Values
POST /project_tag_keys/{project_tag_key_id}/values  Add Project Tag Value
GET  /projects/{claude_project_id}/tags             Get Project Tags
POST /projects/{claude_project_id}/tags             Update Project Tags
```

Four of them concern tag keys: list them, fetch one, read a key's list of values, or add a value to that list. The other two concern a single project, reading its tags or updating them. Only the two `POST` endpoints change anything, and the four `GET` endpoints read.